A junior engineer has just inherited responsibility for a school district's firewall. He likes the idea of AI help, but he has two worries. First, he wants to look at the configuration without altering it. Second, when he does make changes, he wants them lined up before they are committed.

PanOS MCP is a Claude marketplace plugin for controlling Palo Alto Networks PA-Series firewalls and Panorama with AI, and its listing addresses both concerns in one sentence: "Supports staged commits and read-only inspection." Read-only inspection means examining the firewall without modifying it, which fits his first weeks of learning the setup. Staged commits fit his second worry, since changes are staged ahead of the commit. The listed tools reflect the two kinds of work: get_static_routes retrieves information, while add_static_route and delete_static_route make changes.